**Q: The browser's failure message for a download contains double quotes. Won't that garble the line Claude reads unless I add backslashes?**

The API takes care of that, so don't pre-escape the value. With the Claude API's browser use tool (`browser_toolset_20260801`), download events go in the `state_changes` array of a `browser_state` block, and the API renders each one as a line of text. While rendering, it puts double quotes around `url`, `path` and `error`, and it escapes any double quotes and backslashes inside those three values.

A `path` of `/home/user/downloads/price-list.csv`, for example, appears as `Saved to "/home/user/downloads/price-list.csv".` in the completion line. Quoting doesn't make the content safe. All three fields end up in text Claude reads, so treat them as untrusted input.